Test fixtures for a Go parcel-tracking chatbot spell out canned Claude replies as struct literals, each with a role constant and a slice of blocks. None of them compile against v2 of the Claude Go SDK, the upgrade that goes with API version `2026-10-21`.

In v2, `MessageParam` has no `Role` or `Content` field. It is a union whose `OfUser`, `OfAssistant`, and `OfSystem` fields each point to a struct for that role. A literal sets one of those fields and omits `Role`, because each role's type marshals its own role into the JSON:

```go
// v1
reply := anthropic.MessageParam{
	Role:    anthropic.MessageParamRoleAssistant,
	Content: blocks,
}

// v2
reply := anthropic.MessageParam{OfAssistant: &anthropic.AssistantMessageParam{
	Content: blocks,
}}
```

A customer's turn follows the same pattern with `OfUser` and `&anthropic.UserMessageParam`.